After a long meeting with a client and her adult daughter, a student has promises running both ways, a date to check back, and a sense that the client was anxious. He wants all of it recorded without losing track of who owes what.

An entry made with `/client-comms-log --add`, from the legal-clinic plugin in Anthropic's claude-for-legal repository, has a place for each piece. The summary is 2-4 sentences on what happened and what was substantive. Action items go in two directions: what the student owes the client, with a deadline, and what the client owes the student, with expected timing. A follow-up due date is included if applicable. Notes hold anything that matters but fits nowhere else, such as the language used, emotional tone or a family dynamic observed, which is where the client's anxiety belongs.